**When was Anthropic's webinar on measuring how well staff use AI scheduled, and who was presenting it?**

Anthropic's webinar "Measuring AI Fluency at Your Organization" was scheduled for October 13, 2026, from 12:00 to 12:45 PM PT. Anthropic billed it as a practical look from Kristen Swanson, its Head of AI Fluency, at how to measure AI Fluency across an organization. The billing named three things she would cover: what to look at beyond usage, how to collect it without a huge lift, and what good looks like. Shannon McNeil and Brittney Pelfrey, both of Customer Success at Anthropic, were also listed as featured speakers.